The `tracing` crate is the logging system of the Anthropic Rust SDK (in beta). Seeing each Claude API request and response takes two steps. First, add a subscriber to your program, for example this one:

```rust
tracing_subscriber::fmt::init();
```

Second, run the program with this environment variable set:

```bash
RUST_LOG=anthropic=debug
```

With the subscriber in place and that setting applied, the SDK's requests and responses appear in the log.